Each session of a garden-design agent has a token allowance, enforced by a home-made counter that adds up the user's words, the tool results and the system prompt. The agent uses thinking with prompt caching on the Claude Messages API, and the usage that the API reports keeps exceeding the counter's tally.

The missing piece is Claude's earlier reasoning. During tool use, the agent passes thinking blocks back to continue the conversation, and they get cached alongside the other request content. When those thinking blocks are read from the cache, they count as input tokens in the usage metrics.

Cost calculations and token budgets need to include them. The counter can rely on the response's `usage` object and add `cache_read_input_tokens`, `cache_creation_input_tokens` and `input_tokens` to get total input for each request.